**Matching run times across closed work orders**

Suppose the same part goes through the same operation on several closed production work orders, and two or more of them show run hours per unit within about 1% of each other. The Claude for Manufacturing plugin treats that agreement as a sign the hours were posted and not measured, so each of the matching rows gets the flag `probable_standard`. At least two closed work orders for the part and operation are needed. This is the second of the two tests in the `data-consolidate` skill's backflush check.